A conference organizer already has two MCP servers, one exposing the speaker database and one exposing the room calendar. For a new scheduling agent, the developer starts sketching application code that would receive each tool call, forward it to the right server and pass the answer back.

Claude Managed Agents removes that layer with MCP tools, declared through `mcp_toolset`. They give the agent the capabilities that connected MCP servers expose, and Anthropic's orchestration layer runs them. The organizer's application is not the one executing the calls.

Access is granted per server. The scheduling agent can be granted both servers, while a smaller agent that only checks free rooms gets the calendar server alone. The sketched forwarding code resembles the pattern for custom tools, where the application handles `agent.custom_tool_use` events itself. That pattern is for tools the developer runs.